The clinical-trial-protocol skill in Anthropic's anthropics/healthcare repository describes the clinical data required for a BLA (biologics license application) as similar to that for an NDA (new drug application). It then lists four points for biologics. Potency assays are critical. Immunogenicity is monitored throughout development. Manufacturing consistency has to be demonstrated. Post-market safety studies, which the skill tags as REMS, may be required. Claude applies this guidance when the intervention being researched is a biologic.